**Q: I assumed Claude Code's built-in verbs mod only ran in interactive terminal sessions. Does it matter for `-p` runs or my IDE?**

It does as of Claude Code 2.1.333 (November 30, 2026). That release changed the built-in verbs mod, one of the mods shipped with Claude Code, to also run in four more places: `-p` runs, the SDK, Desktop and the IDE extensions.

The off switch gained reach in the same release. Turning the verbs mod off began to apply to conversations exported from VS Code, so your choice carries into those exports. If you need to know whether your installation includes the change, `claude --version` shows the installed version.